Why might a file listing show every upload on the account when only one agent run's results were wanted? In the Claude Platform Files API, that is how List behaves when it has no filter. Narrowing the results to what a particular Claude Managed Agents session wrote to `/mnt/session/outputs/` takes the `scope_id` filter. It is added to the URL as `/v1/files?scope_id=...`, or given to the SDK's `client.beta.files.list` along with `betas: ["managed-agents-2026-04-01"]`.